Priya is adding video calls to a tutoring app built with React Native, and she needs the exact line that pulls Zoom's native meeting library into the Android build. The partner-built Zoom plugin for Claude, kept in the GitHub repository anthropics/knowledge-work-plugins, covers this in the Android setup notes of its React Native Meeting SDK skill. The notes give a representative Gradle dependency taken from the SDK package example:

```gradle
implementation('us.zoom.meetingsdk:zoomsdk:6.7.2')
```

The line names the group `us.zoom.meetingsdk`, the artifact `zoomsdk` and version 6.7.2. Because it comes from an example and is labeled representative, the notes add a warning: "Always verify against your app's RN/Gradle/Kotlin compatibility matrix." RN stands for React Native. Priya therefore compares the dependency with the React Native, Gradle and Kotlin versions her app already uses before she adopts it.